**Could someone show me a sample SSH config for Claude Desktop that goes through a jump host and waits longer before giving up?**

This entry in `~/.ssh/config` on your computer uses a jump host and a 120-second timeout:

```text
Host devbox
  HostName devbox.internal.example.com
  User alice
  ProxyJump bastion.example.com
  ConnectTimeout 120
```

`ProxyJump` names the jump host, `bastion.example.com`, and `ConnectTimeout 120` exceeds the 90 seconds that Claude Desktop connections through a jump host need to go beyond. Add any time that your jump host waits for you, such as for a phone approval. Keep the entry above any `Host *` entry that sets `ConnectTimeout`, then quit and reopen Desktop.